`maxTokens` in PHP, `.maxTokens()` in Java and `MaxTokens` in C# and Go are the SDK spellings of `max_tokens` in the Claude Messages API. Thinking counts toward this limit, and long thinking can consume all of it before Claude's answer begins. Either raise the limit or lower effort, the setting for how readily and deeply Claude thinks. Resumable Messages, in beta, let Claude carry on the same reasoning in another request.